**Where to create the key for an organization's Claude Academy records**

To read the Claude Academy enrollments of one organization through the Admin API, create the key in claude.ai within that same organization. A key belonging to the parent organization can't list them. If a request still fails with the correct key, find out whether HIPAA readiness is enabled, because the endpoint isn't available to such organizations. A parent key and HIPAA readiness produce exactly the same response from `GET /v1/organizations/academy/enrollments`: HTTP 404.